Suppose an organization's employees use a third-party coding tool that sends Claude requests from the vendor's account. For the Cyber Verification Program, those requests currently fall outside the organization's data retention exemption, which is Anthropic's authorization to use Claude Fable or Claude Mythos models under Legacy ZDR. The fact that the organization's own staff operate the tool doesn't bring such requests under the exemption.